**Does an `action_taken` compliance notice always mean our organization got suspended?**

No, suspension is one of three possibilities. In the Claude API's beta Compliance API, a review notice whose `kind.type` is `action_taken` carries an `action` object inside `kind`, and that object's `type` tells you what Anthropic did:

- `warning_letter`: Anthropic emailed the organization a warning.
- `organization_banned`: Anthropic suspended the whole organization.
- `other`: only the notice's `message` names the action.

When processing results from `GET /v1/compliance/review/notices`, check `kind.action.type` before drawing a conclusion. With `other`, the structured fields don't identify the action, so someone has to read `message`. That field also explains how to reply if the notice needs an answer.